**Checking a card design with no backend**

A visual designer is adjusting a product card in the retail storefront of Anthropic's anthropics/commerce-agents examples. He has no API key and no wish to chat with the agent until the right card happens to appear.

Every web app in the examples serves a `/showcase` page for this. It renders each of that app's components from `lib/showcase-fixtures.ts`, and it needs neither the API nor a key, because the data comes from that fixtures file. He opens `/showcase` on the storefront app and sees every component at once.

A teammate who runs the full demo with `run_demo.py` gets the address handed over, since the script prints the storefront's showcase URL when the demo is up. The examples README advises opening this page whenever you change a component.